# Questions and Answers: Validation in the Data Plugin for Claude

**What is pre-delivery validation?**
It is the checking of an analysis before the results are handed over. Data, a data analysis plugin in the Claude plugin marketplace, lists it as one of the areas it covers.

**Which command performs it?**
The slash command `/validate` does. The plugin's listing gives its purpose as "to QA an analysis before sharing," where QA stands for quality assurance.

**What sorts of problems is it meant to find?**
The listing offers two examples. One is survivorship bias, the error of drawing conclusions from only those cases that survived some selection. The other is incorrect aggregation, in which figures are summed, averaged or grouped in the wrong way. They are given as illustrations of the kind of issue to catch, not as a complete list.

**When should it happen?**
Validation belongs before results go to stakeholders, the people for whom the analysis is prepared.

**What else does the Data plugin cover?**
Alongside validation, it covers statistical analysis, data profiling and SQL best practices across dialects, a dialect being a database system's own variant of SQL. The stated aim of the plugin is to take raw data and turn it into clear stories for stakeholders.

**How does `/validate` relate to the other commands?**
It is one of six. The remaining five are `/analyze`, `/explore-data`, `/write-query`, `/create-viz` and `/build-dashboard`.